**My retry library waits a fixed two seconds on any 429. Fine for ramp limit errors from the Claude API during our hourly sync?**

A fixed delay can be too short. After a 429 from a ramp limit, which caps how fast your organization's token usage on a model can grow, wait at least the number of seconds in the `retry-after` header before you retry. Treat the header's value as the minimum and configure the library to honor it. The sync itself needs reshaping too. Scheduled and bulk jobs should start at a low rate and spread their requests evenly instead of firing everything at the top of the hour, since a burst within a few seconds can count as a sharp increase.